For the Ebola outbreak that was current when it gave its testimonial on Anthropic's life sciences page, Danaher's Cepheid named the diagnostic it was relying on. The company, which uses Claude to speed up regulatory documentation for diagnostics in development, said that this test of its own detects the Ebola Bundibugyo strain. The diagnostic it named was the Xpert Hemorrhagic Fever test.